`files`, `generated_files` and `artifacts` are nullable arrays on every message from Get chat messages in the Claude Compliance API (Claude Enterprise only). They list, in turn, attachments, files created through tool use, and versioned documents. Since any of them can be `null`, this Python helper substitutes an empty list before counting:

```python
def count_entries(message):
    return {
        name: len(message.get(name) or [])
        for name in ("files", "generated_files", "artifacts")
    }
```

The documented sample response leaves the `null` arrays out, which hides this case from anyone coding against the sample alone.